**Q: JAKALA had been doing machine learning for years, so I'm puzzled. Was it just short of models when it turned to Claude?**

It was not short of models. Over more than a decade, the Milan-based data and AI company JAKALA had developed hundreds of AI/ML models in-house, among them propensity models, segmentation, marketing mix modeling, geospatial analytics, and recommendation systems. What it lacked, according to Anthropic's case study, was a reasoning engine enterprise customers could trust, so that this work could scale into one repeatable delivery model across regulated industries.

Marco Di Dio Roccazzella, Global Managing Director of JAKALA's Data and AI Business Line, put it this way: "The bottleneck was not model availability. It was model trustworthiness inside multi-step agentic workflows at enterprise scale."